A construction-bid drafting tool gets a `502` after eight seconds while renewing a contractor's Claude credentials. Its developer starts a 30-second timer at that moment, assuming that all of it is available for a retry.

The timer starts too late. The tool bills contractors through Linked billing, part of Claude Platform OAuth, a Beta Service. A refresh that gets a `5xx` other than a `503` refusal (one with a `retry-after` header and top-level `"type": "error"`), or a network drop after the request went out, might have worked and replaced the refresh token. The response is to send it once more, right away.

`auth.claude.com` must receive that second request within 30 seconds of replacing the token. The tool can't see when that happened, so it should count from when the first request was sent and leave time for the second to arrive. A later arrival ends the connection.